**The `settings` input of the Claude Code Base Action**

`settings` passes Claude Code settings to the Claude Code Base Action, either as an inline JSON string or as a path to a settings JSON file. It supports all Claude Code settings options. Among them are `model` to override the default model, `env` for session environment variables, `permissions` for tool usage permissions, `hooks` for pre/post tool execution hooks, and `includeCoAuthoredBy` to include co-authored-by in git commits.

```yaml
- name: Run Claude Code with settings file
  uses: anthropics/claude-code-base-action@beta
  with:
    prompt: "Your prompt here"
    settings: "path/to/settings.json"
    claude_args: '--allowedTools "Bash(git:*),Read,Glob,Grep"'
    anthropic_api_key: ${{ secrets.ANTHROPIC_API_KEY }}
```